**Why PR Steward may start by itself after a settings change**

You had Claude Code's PR Steward agent set to **Off** or **Only when tagged** on claude.ai, changed the option so that you could pick which work it takes on, and now it begins on your GitHub pull requests without being asked. One option explains this, because it both lets you select the work and hands the decision about when to start to each repository's own setting. That option is **Customize**, found under **PR Steward** in **Settings > Code**.